Rosa leads a data engineering group and keeps a wiki page of tool connections her team may attach to Claude Code. People forget to read it, and unlisted connections keep arriving through plugins and command-line flags.

The Claude Code setting `allowedMcpServers` turns that page into an enforced rule. It allowlists the MCP servers users can add, and Claude Code blocks servers that match no entry. The block covers servers that come from plugins and servers that a user passes with the `--mcp-config` flag.

```json
{
  "allowedMcpServers": [
    { "serverName": "github" }
  ]
}
```

Some servers skip the allowlist, such as `managedMcpServers` entries, so Rosa should not treat the list as covering every server. Entries from every settings file merge into one allowlist. To keep teammates from adding entries, the list has to be deployed in managed settings together with `allowManagedMcpServersOnly`.